**How do I get an oversized branch through `/code-review ultra`?**

When Claude Code answers `Diff is too large for ultrareview`, you have two ways to shrink what gets reviewed. The first is to name a base branch nearer to your work, so only the diff against that branch is covered. If you branched from `develop`, run:

```text
/code-review ultra develop
```

The second is to break the change into smaller branches and review them one at a time. The refusal message names the files that add the most changed lines, such as `package-lock.json` or `dist/bundle.js`, so move those onto their own branch first.